The `supplier-quote-request` skill in the Claude for Manufacturing plugin proposes candidate suppliers for an RFQ from the plant's approved supplier list. If the approved supplier table is unavailable, it draws candidates from ERP vendors only and flags every one of them as not confirmed approved. If neither the table nor the ERP is available, it uses the suppliers that the buyer names and gives them the same label.